Where does the extra value belong, in the URL or in the payload? That question settles how the Anthropic Go SDK sends an undocumented parameter to the Claude API. The library's types cover the documented API, and request options from the `option` package handle the rest. A value meant for the query string goes through `option.WithQuery()`. A value meant for a JSON body goes through `option.WithJSONSet()`, which takes a path and a value:

```go
option.WithJSONSet("some.json.path", map[string]string{"my": "object"})
```